Requests from an unlisted address may still succeed shortly after you enable network restrictions for a Claude Platform or Claude Enterprise organization. One explanation is delay: a saved change can need up to 15 minutes, and in Claude Enterprise it can take more time to reach Remote Tools, the Office add-ins, and already-open connections. Another is an unfinished setup, because switching on the **IP allowlist** toggle (beta) changes nothing before **Save** is clicked and confirmed.